A bike-share operator runs an agent that asks the operator's own Node process to reserve docks. After a deploy restarts that process, it no longer knows which requests it had answered, and saving progress to a local file proved fragile.

Claude Managed Agents (beta) keeps the session's event history on the server, so the client can recompute everything from it. Anthropic's TypeScript reference loop for custom tools (tools that the client executes itself) wipes its state on every connection and replays the whole history:

```typescript
seen.clear();
calls.clear();
states.clear();
done = false;
for await (const event of sessions.events.list(session.id)) track(event);
```

Here `sessions` is the client's `beta.sessions`, and `track` records each event in those structures. Nothing depends on what an earlier stream delivered.

One consequence needs handling: a tool that was running when the process died runs again. The dock reservation must therefore be safe to repeat.